The Setup window's macOS and Windows exports, along with the policy templates, changed in Claude Desktop v19.56994.1 (2026-12-22) for third-party (3P) deployments. A setting that has a newer name now appears under both names, for example `allowedEgressHosts` (new) and `coworkEgressAllowedHosts` (old). Admins must keep both values the same, because versions before 19.28495.0 read only the old name.